A developer adding messaging to Zoom Team Chat first has to decide who sends the messages. Posting as a user account calls for the Team Chat API, while an interactive bot that sends rich messages calls for the Chatbot API. These choices correspond to Path 1 and Path 2, the two quick-start routes in `build-zoom-team-chat-app`. That skill ships with the partner-built Zoom plugin for Claude, kept in the GitHub repository anthropics/knowledge-work-plugins.